Whether a law student may send an appointment letter, a document request or a brief status letter straight to a client is the supervising attorney's choice; the alternative is supervisor review. The supervisor likewise decides if an internal memo gets reviewed or stays with the student, and if an intake summary is kept by the student, reviewed at case rounds, or reviewed before the client sees it. A research-start roadmap is something students use directly. These routine, configurable gates are listed in the review-gate table of `build-guide`, a skill in the legal-clinic plugin of the anthropics/claude-for-legal repository.